The `root-cause-capa` skill in Claude for Manufacturing tells Claude to take timing facts from the `## Plant context` block instead of asking the user again, since the `onboarding` skill has already established them. Three items are read there: each data source's timezone and whether its timestamps are zone-aware or naive (lacking a timezone); the production-day boundary with the cross-midnight attribution rule; and the observed clock skew from the offset self-check.